**Model-specific fast mode conditions for Claude Console organizations**

Claude Console organizations face extra conditions for Claude Code fast mode that vary by model. Opus 5, whose fast mode is in research preview, requires that fast mode access be provisioned for the organization. Fable 5.2 and Opus 5.5 carry a different dependency: whether fast mode works with them also depends on the organization's usage tier. These conditions come on top of being a paid Console organization.